A developer at a logistics company runs an agent that reconciles freight invoices on the company's own servers. She starts the worker from her home folder and expects files to appear in `/workspace`, as in the samples she copied, but they land next to her shell scripts.

This is the default behavior for self-hosted sandboxes in Claude Managed Agents (beta). The worker, the process that runs an agent's tools on your host, uses the current directory unless told otherwise. `/workspace` appears in the self-hosted samples, and Anthropic's cloud sandboxes keep skills and repositories there, but it is not the worker's default.

She sets the directory explicitly. The `ant` CLI takes `--workdir`, and the directory must exist before the worker starts. SDK workers take `workdir` (`Workdir` in Go).

```bash
ant beta:worker poll --workdir /workspace
```

This command reads `ANTHROPIC_ENVIRONMENT_ID` and `ANTHROPIC_ENVIRONMENT_KEY` from the environment.